A museum educator, Henrik, plans to show visitors several code-made artworks on one kiosk and doesn't want them relearning the buttons for each piece.

The algorithmic-art skill in anthropics/skills builds every artwork on `templates/viewer.html` and labels certain parts of that template FIXED, meaning Claude should always include them exactly as shown. They are:

- the layout structure of header, sidebar and main canvas area;
- the Anthropic branding, meaning UI colors, fonts and gradients;
- the sidebar's Seed section, with a seed display, Previous/Next buttons, a Random button, and a jump-to-seed input with a Go button;
- the sidebar's Actions section, with buttons such as Regenerate and Reset.

A seed is the number that determines one reproducible variation. According to the skill, these fixed parts provide a consistent user experience, so Henrik's visitors would meet the same frame and seed controls on every piece.